`ComputerScrollInput` is the input object for the `scroll` action of the Claude Messages API computer toolset, and it has four fields. `scroll_amount` is the number of "clicks" of the scroll wheel. `scroll_direction` is a `ComputerScrollDirection`, one of four strings. The other two fields, `coordinate` and `text`, are optional and may be null.

```
scroll_amount: number
scroll_direction: "up" or "down" or "left" or "right"
coordinate: optional array of number or null
text: optional string or null
```